**Q: Subscribed to Claude Max on my iPhone. How do I cancel?**

Cancel it on the iPhone. A Pro, Max, or Ultra plan bought through Claude for iOS has its subscription and payment handled directly on your iOS device. In Claude for iOS:

1. Open the side menu.
2. Tap the gear or your initials at the bottom.
3. Tap "Billing."
4. Select "Manage subscription" and follow the prompts for cancellation.

Finish at least 24 hours before your next billing date so that you aren't charged for the next period. The cancellation takes effect at the end of the current billing period, and you keep the paid plan until then.